For requests that might last until the Claude API server's time limit, a developer can get a 200 response in place of a `timeout_error`. The response then signals what happened through `stop_reason: "server_timeout"`. Exceptions exist, so the swap does not cover every case. The feature that provides it has to be enabled, is in beta, and is called Resumable Messages.